**Message threads: short-lived storage that still isn't ZDR**

Message threads are a beta Messages API feature on Claude Platform that holds a conversation on the server between turns, so each request carries only the new messages. The API keeps a thread's contents in memory alone, never writes them to durable storage, and deletes them no more than 1 hour after the thread was last used. These properties do not qualify the feature for zero data retention (ZDR). Its ZDR status is "Not eligible", however brief the holding period is.